Over its life, a file used with Claude may be uploaded, cited by `file_id` in Messages requests, looked up with a list or retrieve operation, and finally removed with a delete operation. A file produced by a skill or by the code execution tool can also be downloaded. All of these steps belong to one part of the Claude API, the Files API.